Searching only the user prompt for the answer text misses most of the ways in which an eval of a Claude agent can hand over its own solution. The answer may sit in the system message, in a tool's description, in a readable file or among the few-shot examples, and a close rewording counts as much as an exact copy. Examples pasted in from the golden set of references are a frequent cause. The name for this defect is label leakage.